**New here. I have some scripts on my laptop that call Claude with an old workspace key a teammate gave me. What should I move them to?**

Use CLI sign-in. For code that you run on your own computer, signing in with the CLI is the recommended way to replace a legacy workspace key on Claude Platform.

A workspace key is the older kind of Developer API key. It isn't linked to any person or service account, and it keeps working after the people who set it up have gone. Where code runs decides its replacement: your laptop scripts fit CLI sign-in, a workload with an identity provider fits Workload Identity Federation, and any other code gets a personal or service account key.